**Q: What formats does Zoom RTMS deliver? I need to know what I'll be decoding.**

The RTMS (Real-Time Media Streams) bot guide in the partner-built Zoom plugin, kept in Anthropic's anthropics/knowledge-work-plugins repository, describes three kinds of media data that the bot processes:

- Audio arrives as Opus/PCM streams, per speaker.
- Video arrives as H.264 encoded frames.
- Transcription arrives as real-time text with speaker labels.

Processing this data is step 5 of the guide's six-step flow. It begins once the bot has completed the signaling WebSocket handshake, connected to the media WebSocket and subscribed to the meeting's streams.